Remote Control is a feature of Claude Code that links claude.ai/code, or the Claude app for iOS and Android, to a Claude Code session running on your own machine. Once the link is in place, a task begun at your desk can be continued from a phone, a tablet or a browser on a different computer. The feature is offered on Pro, Max, Ultra, Team and Enterprise plans and does not work with API keys. It applies to Claude Code sessions, not to conversations in other Claude products.